**A teammate says the feature eligibility table is the final word on what HIPAA readiness covers in the Claude API. True?**

Not quite. The official source of truth is your signed Business Associate Agreement (BAA) with Anthropic, whether you accepted the standard one in the Claude Console or negotiated a custom one. Before you send protected health information (PHI) through a feature, check the BAA along with three other references:

- The [HIPAA Implementation Guide](https://trust.anthropic.com/resources) shows which features are covered and gives detailed configuration and compliance requirements.
- The feature eligibility table shows whether each feature listed in it is eligible for HIPAA readiness.
- The PHI handling guidelines matter for features that restrict where PHI can appear. With structured outputs, for example, PHI must stay out of JSON schema definitions.